A podcast transcription pipeline summarizes episodes with the Claude API. Its maintainer has been dumping environment variables into logs and guessing whether the job signs in with a static key or with a short-lived token from the cluster's identity provider.

The `ant` CLI answers that directly. The Anthropic SDK picks its credential through a precedence chain in which the first available source wins, and this command reports the winner:

```bash
ant auth status
```

Run it from inside the workload to see whether an API key or Workload Identity Federation (the exchange of an identity provider's JWT for an Anthropic access token) is in use. Inspecting the SDK debug logs is the alternative. The check matters because `ANTHROPIC_API_KEY` outranks the federation environment variables, so a key left in the environment takes over without any warning.